**Running every Claude Code subagent on one model**

Setting `CLAUDE_CODE_SUBAGENT_MODEL` alone stopped guaranteeing a single model for all subagents in Claude Code 2.1.251, because a model named in an agent definition or chosen at spawn time took precedence over it. Version 2.1.257 (September 1, 2026) supplied a way to disregard both kinds of override, so that all subagents used the `CLAUDE_CODE_SUBAGENT_MODEL` value or the main model. The environment variable that does this is `CLAUDE_CODE_SUBAGENT_MODEL_FORCE`.